The Allo plugin on the Claude marketplace lists its tools by name, and every name shown begins with the prefix `allo_`. Five examples from the list are:

```
allo_crm_search
allo_get_me
allo_get_calendar
allo_get_call_flow
allo_get_team_analytics
```

The words after the prefix are lowercase and joined by underscores. Allo itself is a connector for SMS, call transcripts and recordings, and CRM contacts and deals.